**Q: Checking my understanding of Claude Managed Agents: I specify what the agent does, and Anthropic actually runs it. Right?**

Yes. With Claude Managed Agents, the developer defines the agent's tasks, its tools and its guardrails, and Anthropic runs the agent on Anthropic's infrastructure. Execution is steered by a built-in orchestration harness, the component that manages the agent's loop. That harness makes three kinds of decisions: when to call tools, how to manage context and how to recover from errors. The developer supplies the definition of the agent, and the harness handles those runtime choices.